Matter workspaces in an IP practice profile are switched on for private-practice settings, shown as `Enabled: ✓` under `## Matter workspaces`, and stay off when the user works in-house. That choice follows from the practice setting, which also shapes the approval matrix of the enforcement posture and is written to a `**Practice setting:**` line under `## Company profile`. The instructions for recording it come from `cold-start-interview`, the onboarding skill of the ip-legal plugin in Anthropic's claude-for-legal repository.